**Adding Fable 5 fallbacks throughout a codebase**

Rolling out fallback from Claude Fable 5 to Opus 4.8 means touching every entry point that builds an API request, including retry buttons, message regeneration and tool-use continuations. No account-level switch does this in one step. For a faster way to apply the change across all of that code, Anthropic points developers to its migration guide and to the `claude-api` skill.